Moving live traffic into a new workspace prevents a long-lived coverage hole for a platform offering Enterprise Frontier Safeguards (EFS) on Claude Platform, Claude Platform on AWS, or Claude Models on Google Cloud (Anthropic managed). In a workspace that is already serving traffic, requests made shortly after the record of Anthropic personnel's data access is enabled may stay outside it for the whole time they are kept. The record in question is Access Transparency, part of the Compliance API.